**Q: I was steering Claude Code from my phone and the connection dropped with "Remote Control was turned off by your organization's policy". Did my Wi-Fi cause that?**

No, this message reports a policy change and has nothing to do with your network. Remote Control is the Claude Code feature that connects claude.ai/code or the Claude mobile app to a session running on your own machine. "Remote Control was turned off by your organization's policy" appears when your organization's policy stopped allowing the feature while your session was connected, so Claude Code disconnected it. The wording separates it from "Remote Control is disabled by your organization's policy", which means that a policy blocks the feature. "Turned off" tells you specifically that a connected session lost permission partway through.